Two founders of a meeting-notes startup disagree about how to get live Zoom audio into their server. Tomás wants to use a ready-made library, while Wei, whose other services are written in a language Zoom's libraries don't cover, thinks they may have to speak the protocol themselves.

Both routes appear in the zoom-rtms skill of the partner-built Zoom plugin in anthropics/knowledge-work-plugins on GitHub, which describes two approaches to Zoom Realtime Media Streams (RTMS).

The SDK, `@zoom/rtms`, is the recommended one. It suits most use cases, and its complexity is low because it handles the WebSocket work. A manual WebSocket implementation suits custom protocols and other languages and gives full control, but its complexity is high because the developer implements the full two-phase protocol: a signaling WebSocket first, then a media WebSocket. Tomás's route is the default, and Wei's fits if they need a non-SDK language.